**I assumed that once you pin where inference runs, the pin is permanent. A teammate says a model upgrade can remove it. Who's right?**

Your teammate. In Claude Managed Agents (beta), the pin is the `inference_geo` setting, and it lives inside the agent's `model` value. An update to a new model replaces that whole value, so leaving `inference_geo` out removes the pin.

One situation behaves differently. When the agent lists other agents that have the same pin, omitting it makes the API return a 400 error instead of dropping it, so the pin has to be in the update.

To keep the pin in either case, retrieve the agent and resend it, for example `"inference_geo": "us"`. Java and PHP spell the setting `inferenceGeo`, while C# and Go use `InferenceGeo`.